**How much of Claude Code's saved memory actually gets read when I start a session?**

With auto memory on (the notes Claude writes for itself across sessions), Claude Code loads the start of the `MEMORY.md` index when the session begins: the first 200 lines or the first 25KB, whichever limit is reached first. Whatever sits past that cutoff isn't part of the startup load. Claude keeps the index short by moving detailed notes into separate topic files in the same memory directory, such as `feedback_testing.md`, while `MEMORY.md` holds one line per memory and tracks what is stored where.